# Worked Example: From a PDF Request to a Draft `pdf-editor` Skill

This example takes the `pdf-editor` skill, which the skill-creator guide in the plugin-dev plugin (anthropics/claude-plugins-official) uses to illustrate planning, and carries it through initialization and editing. A skill is a directory with a required SKILL.md file and optional resources that Claude can use.

**Plan.** The sample query is "Help me rotate this PDF." The guide observes that rotating a PDF requires re-writing the same code each time, so a `scripts/rotate_pdf.py` script would be helpful to store in the skill.

**Initialize.** The skill is new, and the guide says to always run `init_skill.py` for a skill created from scratch. With the skill name filled in, the command reads:

```bash
scripts/init_skill.py pdf-editor --path <output-directory>
```

Had the skill already existed and needed only iteration or packaging, initialization would be skipped.

**Inspect the result.** The script creates the skill directory at the specified path and generates a SKILL.md template with proper frontmatter and TODO placeholders. It also creates the example directories `scripts/`, `references/` and `assets/`, and adds example files to each that can be customized or deleted.

**Complete SKILL.md.** The guide sets three questions for the finished file:

1. What is the purpose of the skill, in a few sentences?
2. When should the skill be used?
3. In practice, how should Claude use the skill?

The third answer must reference all the reusable contents developed for the skill. For `pdf-editor`, that means SKILL.md mentions `scripts/rotate_pdf.py`, so that Claude knows how to use it.